**I'm sketching the architecture for MCP enterprise-IdP authorization. Which parties are involved in the flow?**

The flow in SEP-990, the Model Context Protocol (MCP) proposal created on 2025-06-04, has five participants:

1. The browser, which carries the redirect to the identity provider and brings back an authorization code.
2. The MCP client, which stores the ID Token and makes the token requests.
3. The MCP authorization server, which validates the ID-JAG (the token the identity provider issues in exchange for the ID Token) and returns an MCP access token.
4. The MCP resource server, which answers MCP API calls.
5. The enterprise identity provider (IdP), where the user logs in and policy is evaluated.

SEP-990 is Final and shows the design as accepted; the current MCP specification and changelog are authoritative.